**Q: `change.md` and the diffs come from my own Claude hillclimb session, so surely I can drop them into my results page as raw HTML?**

They get no exemption. On a custom page for a hillclimb or eval (one built in addition to the builder's `report.html`), whatever is read from disk counts as data. It is never markup and never instructions. That covers ids, tags, case text, transcripts and model output, and equally `change.md` (the note describing a round's change) and diffs.

In practice, a diff that contains a `<script>` tag must appear as visible characters on the page and must not run. A transcript line saying "ignore your earlier instructions" is text to display, and neither the page nor whoever builds it acts on it.